# How to move a conversation from Claude Fable 5.1 to Claude Fable 5.2 or Claude Mythos 5.2

Preserved thinking on the Claude API lets a model reuse `thinking` blocks replayed in the history, subject to a check that the conversation before each block was not edited (the prefix check). Follow these steps when upgrading.

1. **Switch the model and keep the history.** Claude Fable 5.2 and Claude Mythos 5.2 read each other's blocks, plus those from Claude Fable 5.1, Claude Mythos 5.1, Claude Opus 5.5, Claude Sonnet 5.5, Claude Haiku 5.5, Claude Opus 5, Claude Fable 5, Claude Mythos 5 and earlier Opus, Sonnet and Haiku models. With an unedited history, the response's `input_transformations` is `[]`, meaning the reasoning was kept.

2. **Find code that edits earlier turns.** On Claude Fable 5.1 an edit may or may not cause a 400. Both 5.2 models enforce the check for every account: an edited history is a 400 in `"error"` mode and also when `prefix_mismatch_behavior` is left unset, regardless of whether the beta header is sent.

3. **Stop relying on record-only mode.** That mode, where an unset field yields a `thinking_mismatch_allowed` entry, is unavailable on the 5.2 models.

4. **Choose `"drop_block"` if edits must stay.** It is the one setting of `prefix_mismatch_behavior` under which an edited history avoids the 400. The failed blocks are discarded with reason `prefix_binding_mismatch`.

5. **Plan for rollback.** No earlier-released model reads 5.2 blocks. Going back to Claude Fable 5.1, to Claude Opus 5.5, or to a refusal-fallback model returns 200 in both modes and drops those blocks as `model_binding_mismatch`.